**How to set up your first plugin marketplaces in Claude (Team and Enterprise plans)**

Plugin marketplaces are the collections through which an organization distributes plugins to its members. Before starting, confirm two things. You must be an Owner or Primary Owner, or, on an Enterprise plan, hold a custom role that includes managing the organization's libraries. Both Cowork and Skills must be enabled for the organization.

*Decide on the default.* Anthropic's Knowledge Work marketplace is already in your organization. If it isn't relevant to your teams:

1. Open Organization settings > Plugins & skills and click the "Marketplaces" tab.
2. Find Knowledge Work and click the menu button in the upper right corner.
3. Select "Remove."

*Add other Anthropic-built marketplaces.* Anthropic offers them for functions such as legal and finance.

1. On the "Marketplaces" tab, click "Add," then "Add marketplace."
2. Select "Browse Anthropic sources."
3. Click "Add" on each marketplace that should appear for everyone in the organization.

These marketplaces are listed under readable names such as "Knowledge Work" and not under the slug of the underlying repository.

*Upload your own plugins to a manual marketplace.*

1. Click "Add," then select "Upload a plugin."
2. For a first marketplace, "Upload to a new marketplace" is selected for you. Later uploads can use "Add to an existing marketplace."
3. Enter a name for the marketplace.
4. Drag the files in, or click the upload prompt and pick a file. Every file has to be a valid .zip smaller than 200 MB.
5. Repeat for each plugin, then click "Upload."